**Covered and not covered: which spend Claude Enterprise project tags reach**

When Anthropic's Claude changelog announced project tags in beta on November 6, 2026, it said that Claude Enterprise organizations could tag projects with their charge codes or client-matter numbers and see most project spend grouped by tag. The table compares how different kinds of use were treated in that announcement.

| Kind of use | Covered by project tags? |
|---|---|
| Chat in a project | Yes |
| Cowork in a project | Yes |
| Claude Code in the terminal | Yes, once the project ID is added to `settings.json` as `attributionProject` |
| Claude Code on desktop | Yes, once the project ID is added to `settings.json` as `attributionProject` |
| Claude Code on the web | No |
| Claude in Slack | No |
| Claude in Chrome | No |
| The Claude API | No |

Claude Code appears on both sides of the line. Its terminal and desktop forms can be attributed to a project through the `attributionProject` setting, while its web form is not covered. The four uncovered products are examples that Anthropic named, and the list is not presented as complete.

Two further limits depend on where and when the work happens rather than on the product. Work outside a project receives no tag, and neither does spend that came before the tag was set. A project tagged partway through its life will therefore show only its later spend under that tag, which is why Anthropic recommends that tags be set before the work starts.